An operator who finds 2 GiB too generous for one Git push can lower that ceiling on a self-hosted Claude Managed Agents server, down to a floor of `1048576` bytes. The default, written in bytes, is `2147483648`. The number applies to each push separately and states the most that the push can send. The key to edit is `git.max_push_bytes`, and `CMA_GIT__MAX_PUSH_BYTES` is its matching environment variable.